**Questions and answers about features by Claude plan**

The answers reflect Anthropic's pricing page for Claude.

**What does a paid individual plan add over Free?**
Pro, Max and Ultra each add Claude Code, Claude Data, Claude Science, Research, Claude in Chrome and Claude Duet. They also add Claude for Microsoft 365, Claude for Microsoft Outlook, Claude for Google Workspace (beta), and the ability to hand off and schedule tasks.

**Who can use Claude Duet?**
Claude Duet, labeled new, comes with Pro, Max, Ultra and Team and is missing from Free. Both Enterprise plans list it as a private beta. Availability depends on the billing country.

**Does Ultra include every feature?**
No. Claude Motion, Claude Tag, Enterprise search, and project sharing and collaboration are absent from Ultra, Max, Pro and Free. The Team and Enterprise plans include all four.

**Which models does a Free user get?**
Sonnet and Haiku, which are available on every plan. Opus is on all plans other than Free.

**Does a more expensive plan list a larger context window?**
It does not. Every individual and organization plan lists up to 1M, and the figure varies by model.

**How does model training differ between plans?**
The individual plans (Free, Pro, Max and Ultra) list model training as "Opt-out". Team and both Enterprise plans list it as "None by default".